What does the first message to an agent look like when it is sent from a shell script? A developer of an open-source knitting-pattern editor has a Managed Agents session ready, its ID in `$SID`, and would like the prompt to stay readable in the script.

The `ant` CLI builds request bodies from YAML on stdin, so the kickoff, the message that starts the work, is a heredoc:

```sh
ant beta:sessions:events send --session-id "$SID" > /dev/null <<'YAML'
events:
  - type: user.message
    content:
      - type: text
        text: Summarize the repo README
YAML
```

At the top level sits an `events:` list with one item of `type: user.message`. Its `content` holds an entry of `type: text` and the prompt under `text`. The `> /dev/null` discards the command's own output. In the interactive loop (`ant` 2.14.1 or later, with `jq`), this step follows opening `ant beta:sessions:events stream` and `sleep 1`.